**Scenario: one engineer prepares a Cloud Storage bucket for EFS through the Admin API**

Priya's organization uses Enterprise Frontier Safeguards (EFS), a beta, and she is to set up customer-owned storage on Google Cloud Storage using the Admin API. The bucket will keep a workspace's Sealed Safety Data in the organization's own cloud account. She tells her colleagues early that owning the bucket won't let the team read that data.

Choosing a project comes first. One candidate runs a nightly job that strips custom roles, so she rules it out: the project must be free of automation that removes custom roles, grants or buckets. On her machine she confirms Terraform 1.9 or later and the Google Cloud CLI.

Her permissions come next. Priya isn't Project Owner and holds `roles/storage.admin` and `roles/cloudkms.admin`. That is half of the alternative set, so she requests `roles/iam.roleAdmin` and `roles/serviceusage.serviceUsageAdmin`. She also finds a colleague with `roles/orgpolicy.policyAdmin` on the Google Cloud organization, which any policy change needs. Being made Project Owner wouldn't have supplied that role.

The work then runs in three parts:

1. Check the Google Cloud organization policies.
2. Create and test the bucket.
3. Use the bucket in a workspace.

On her route, the bucket is registered with the Admin API, created with a Terraform file, and activated with the Admin API. The Terraform file still comes from the Claude Console. Had she chosen the Console route, she would have created the bucket with Terraform and connected it in the Console.